An analyst tracking suppliers has a graph whose company nodes show only a one-line label taken from whichever report mentioned them first. She wants a real write-up for each important company but isn't sure what to put in the prompt. The entity summarization step in the Claude Cookbook knowledge graph guide, written in Python and run on `claude-sonnet-5-5`, offers a template.

It supplies four inputs: the entity's name, its type, the source excerpts that mention it, and its known relations in the graph. It then asks for three outputs. The first is a 2-3 paragraph factual summary synthesized from the excerpts. The second is 3-5 atomic key facts, each traceable to the sources. The third is a time range in YYYY or YYYY-MM format, with "unknown" or "ongoing" where appropriate. Giving Claude both the pooled text and the graph edges lets it write one profile from many scattered mentions.